**`x-should-retry` response header and Claude Code**

`x-should-retry` is a response header that Claude Code consults when a request has failed and it is deciding whether to retry. A value of `true` marks the response as retryable, and `false` marks it as not retryable. The header is one input to that decision rather than the only one. An LLM gateway between Claude Code and the upstream provider should pass along whatever value the upstream sent, unchanged.